**Reference: the 24 tools of D&B Risk Analytics, grouped by name**

D&B Risk Analytics, the Dun & Bradstreet plugin in the Claude marketplace, comes with 24 listed tools. Each identifier starts with the prefix "RA" and finishes with the suffix "Tool". The marketplace shows them as one flat list of names. The groups below are a study aid based on the words in those names and are not categories defined by Dun & Bradstreet.

| Group | Count | Tools |
|---|---|---|
| General | 4 | RAPortfolioTool, RASearchTool, RAOverviewTool, RAHistoryTool |
| Scores, risk and profile | 7 | RAScoreAndRAtingsTool, RACompositeRiskScorecardTool, RARiskEngineTool, RAFinancialTool, RACyberRiskTool, RAESGTool, RADiversityTool |
| Ownership and relationships | 4 | RACorporateLinkageTool, RAUltimateBeneficialOwnerTool, RAControlAndOwnershipTool, RACounterpartiesTool |
| Filings, government and events | 3 | RAPublicFilingsTool, RAGovernmentIndicatorsTool, RASpecialEventsTool |
| Screening, alerts and notifications | 6 | the remaining six names |

The five rows add up to 24. One spelling deserves attention when the names are copied: RAScoreAndRAtingsTool is written with a capital "A" in "RAtings", exactly as shown. The second row is the largest, and three of its seven names contain the word "Risk": RACompositeRiskScorecardTool, RARiskEngineTool and RACyberRiskTool. Two names in the third row mention ownership directly, RAUltimateBeneficialOwnerTool and RAControlAndOwnershipTool, while RACorporateLinkageTool and RACounterpartiesTool complete that group. The smallest row holds the tools named for public filings, government indicators and special events.